# Signing in to a plugin server for local Code sessions

For local Code sessions in Claude Desktop on 3P to use a plugin's OAuth-protected remote MCP server, the user needs a sign-in made in **Code**. A local Code session that loads the plugin has to be running first, because the sign-in can't be started otherwise. With that session active, the user goes to **Plugins** in Code, selects the plugin, and clicks **Connect** on the server's row.